Before a theater company retires the label for a production that has closed, its developer starts writing a backup script, afraid that old Claude projects will lose the label.

The backup isn't needed for that purpose. With project tags, archiving a tag key (the category) or a value on its list changes no project. Projects keep the tags that they have, and the Claude Admin API still returns them, for example from this request:

```
GET https://api.anthropic.com/v1/organizations/apps/projects/{claude_project_id}/tags
```

The developer's code should therefore expect to see archived tags in responses. The retirement itself isn't something the script does. An organization owner archives or restores a tag key, or a value on a tag key's list, from the tags page in claude.ai at https://claude.ai/admin-settings/tags. The Admin API project tag endpoints are in beta, with the beta header `ce-project-tags-2026-10-09`.